**We're about to deploy `disableSideloadFlags` to laptops. Will people lose their skills in Cowork?**

Skills survive in Cowork. When the managed Claude Code setting `disableSideloadFlags` is deployed to a device through MDM, OS-level policy, or a managed settings file, the Claude desktop app doesn't pass the plugins it manages to Cowork sessions on the user's machine. App-managed plugins include those synced from claude.ai and those your organization deploys through the app. The skills inside those plugins stay available, though, as do the skills enabled for the user's claude.ai account.

Local Code sessions differ here, since they start without the claude.ai account skills. Check app versions before rollout: before Claude Desktop v1.44121.0, these Cowork sessions failed at startup instead.